Civic IQ, listed in the Claude marketplace for companies selling to US state and local government, requires a Civic IQ account. A free plan is available with no credit card. That plan includes RFP (request for proposals) search, signal search and limited contact lookups. Five features are part of paid plans: vendor spend, contracts, nearby agencies, digest workspaces and alerts.